**Q: I manage a support team that's about to start walking customers through forms with Zoom co-browsing. What should my training cover?**

A: Four topics are listed for support agent training in the Form Completion Assistant use case of the partner-built Zoom plugin. Agents should learn which fields are masked (hidden from them during the session) and which are visible. They should learn to use the annotation tools effectively; in the guide's workflow example, the agent uses a pen tool to highlight the field the customer should fill in next. They should know when to suggest breaks on complex forms. The fourth topic is privacy compliance requirements. The same guide estimates the training time at 4 hours per agent.